The veriacta component of VeriActa, a legal plugin in the Claude marketplace, answers questions about EU law and the law of European countries. According to the plugin's listing, the countries it covers "today" include Poland, Spain, Germany, Denmark, the Netherlands, Ireland, Finland, France, Sweden, Italy, Czechia, Estonia and Slovakia. These thirteen names are not the whole list of countries that the listing gives.